**An empty panel on the usage dashboard**

A cloud cost analyst at a manufacturer built a chart of how many tokens Claude reuses between calls in Word and Excel. The company runs Claude through Amazon Bedrock, and the chart stays blank. She is hunting for a switch to turn reuse on.

The Office agents add-in already requests prompt caching unconditionally. What her custom OpenTelemetry collector lacks is the reporting. On the `agent.stream` span, emitted once per API call to Claude, `cache_read_tokens` (tokens served from the prompt cache) and `cache_creation_tokens` (tokens written to it) are set from the provider's API response. They are omitted when the response doesn't include them.

Prompt caching is available for Claude Platform. When Anthropic documented this behavior, Amazon Bedrock and Google Vertex AI did not yet return these fields through the client the add-in uses. The attributes will begin appearing automatically once her provider supports them.